Each call made by an e-book formatting agent is heavier than the last, because every chapter it has checked travels along in the conversation. The developer wants to give `claude-sonnet-5-5` a token target for the whole job and fears the swelling uploads would exhaust any sensible number.

A task budget fits, because it measures what Claude sees: thinking, tool calls, tool results and text. It does not measure the request payload. When the client resends the conversation within an agentic turn (everything Claude does in response to one user message without tool results), the budget drops only by generated tokens and previously unseen content.

Set `task_budget` with `"type": "tokens"` and a `total` inside `output_config`, and send the beta header `task-budgets-2026-03-13`. The feature is in beta on the Claude API, Claude Platform on AWS, Google Cloud and Microsoft Foundry. It is advisory; `max_tokens` remains the enforced per-request limit.